Meera leads growth for a travel booking site. Reading reports is only part of her week; she also runs tests of page variations and tailors content to different visitors. She asks whether an AI assistant can help manage that work or can only look at results.

The Zoho PageSense MCP connector on the Claude marketplace goes beyond reading data. With the required permissions, it can manage experiments and personalization workflows, and its listing says the purpose is to improve website engagement and conversions. The condition matters for Meera's planning: the management ability is stated only for cases where those permissions are in place, so she should confirm them before counting on it. Separately from managing, the connector can access insights from experiments, heatmaps, funnels, polls, and visitor analytics.